Custom tools in a Claude Managed Agents (beta) session on a self-hosted sandbox get their results from whatever serves them, and that can be a worker or a client. If neither one serves a given tool, the agent's call to it never returns. The session then sits `idle` with a `requires_action` stop reason. A call that needs your tool confirmation looks the same, so rule that out as well.